# The three tools in a Claude API orchestration mode

Orchestration mode is a session-level switch that you build on the Claude API. It is not an API parameter. Anthropic's Python example runs `claude-opus-5-6` at `xhigh` effort and toggles the mode with mid-conversation system messages, so it needs a model and platform that support them. Three tools divide the work.

**`Workflow`** is a custom tool that splits a large task into independent subtasks, runs them as parallel agents and collects the results. Its input has a single required property:

```python
"input_schema": {
    "type": "object",
    "properties": {
        "subtasks": {
            "type": "array",
            "items": {"type": "string"},
            "description": "Independent subtask prompts to run as parallel agents",
        }
    },
    "required": ["subtasks"],
},
```

The tool's description holds two permission rules. The baseline is opt-in: the tool is for cases where the user explicitly asks for a workflow, or where a system message confirms that orchestration mode is on. The second rule is standing consent, meaning permission that does not have to be requested again. While the mode is confirmed on, the model is told to write and run a workflow for each substantive task by default, to favor adversarial verification, and to work alone only on conversational turns or trivial mechanical edits. A system message that turns the mode off restores opt-in.

**`bash`** is defined by Anthropic, so the declaration carries just a type and a name. The example's own code executes the commands locally.

```python
BASH_TOOL = {"type": "bash_20250124", "name": "bash"}
```

**`report_findings`** is a custom tool given to subagents so that results return as structured JSON instead of prose. Its description says to call it exactly once, after investigating, and that the call ends the task. It requires a `summary` and a `findings` array, and every finding requires `claim`, `evidence` and `severity`.